A "Could not resolve host" error for cms.gov or oig.hhs.gov means the command sandbox is cutting off network access, and the fix is to run the download again with the sandbox disabled. The same download also depends on two tools being on PATH: `unzip` and poppler's `pdftotext`, the latter available through `brew install poppler`. These requirements apply when seeding public reference data for Anthropic's `fraud-detection` skill in the anthropics/healthcare repository.